**Worked example: from closing to a contract export with integration-management**

Suppose an in-house M&A lawyer has just closed an acquisition and uses the integration-management skill from the corporate-legal plugin in Anthropic's anthropics/claude-for-legal repository.

**Matter check.** The skill directs Claude to look at `## Matter workspaces` in the practice-level CLAUDE.md. For an in-house user, `Enabled` is `✗` by default, so practice-level context applies. Had workspaces been enabled with no active matter, Claude would be required to ask which one applied, offering `/corporate-legal:matter-workspace switch <slug>` or `practice-level`. Files of other matters stay off limits unless `Cross-matter context` is `on`.

**Setup.** She runs `--init`. Claude is to take the deal code, target, close date and deal lead from `deal-context.md`, a file tied to the M&A cold-start interview, and to carry over post-close items from `closing-checklist.yaml` where that file exists. This mode reads the purchase agreement to build the phased workplan and consent tracker, though a deal summary or closing checklist can also serve as a starting input.

**Contracts.** She uploads a contract list under `--contracts`; a repository or the disclosure schedule are the other recorded origins. A Required Consent lands in tier 1, a material consent-required contract in tier 2, one with a change-of-control provision in tier 3, and one that auto-assigns in tier 4. Each is also labeled `auto-assign`, `consent-required`, `coc-provision` or `silent`.

**Upkeep.** A status document she uploads is parsed with `--update`, which also accepts manual changes, and `--report` produces a status report.

**Export.** To get the contracts section as a CSV file, she runs:

```
/corporate-legal:integration-management --export --format csv --section contracts --deal [code]
```

The alternative format is `table`, and the other sections are `all`, `consents` and `workplan`.